While drafting a newsletter for a local programmers' meetup, its organizer had to explain why Anthropic's developer gathering in Tokyo came with an extra day, and he did not want to guess at the reason.

Anthropic stated the reason itself. Demand to attend Code with Claude in person "far exceeded our expectations," the company said, and it wanted to give more people access to the event experience. It therefore added a second day, named Code with Claude: Extended, scheduled in Tokyo for 11 June 2026. That day was just for independent developers and early-stage founders. The same demand shaped admission, since space was limited and invites to Extended were made to existing applicants. The organizer can accurately write that the extra day was Anthropic's response to in-person demand.